**Q: What size should I resize photos and PDF pages to before sending them to Claude? Our scanner outputs very high resolution.**

Downscale to what the task needs, and start from 1280×720 if you have no better number. That is a safe default which caps an image near 1,200 tokens.

Claude's vision inputs are tokenized by pixel area, at roughly one token per 28×28 patch. At 1280×720 that is 921,600 pixels divided by 784 per patch, or about 1,175 tokens. Cost therefore follows resolution, not information content, so a full-resolution scan bills for all of its pixels however little it shows. These figures reflect the current formula, so verify it in Anthropic's Vision docs before you size a budget around it.